**Pointing a model at the Agent Skills activation tool**

Some agents load Agent Skills through a tool of their own that takes a skill name and returns the skill's content. Their model has to be told when to use that tool and what to pass it: the trigger is a task matching a skill's description, and the input is the skill's name. For a tool named, for example, `activate_skill`, the key wording is:

```
When a task matches a skill's description, call the activate_skill tool
with the skill's name to load its full instructions.
```

That wording belongs in the instruction block for dedicated-tool activation, placed alongside the skill catalog that lists available skills.